Dev's project runs a script at session start that takes three minutes to fetch dependencies. His app times out after one minute. He had written the default limit into his code explicitly, assuming it changed nothing.

It does change something. In TypeScript Agent SDK v0.3.304 or later, `startup()` (the function that readies the Claude Code subprocess before a prompt) treats an unset `initializeTimeoutMs` differently from a set one.

If it is unset, the time that SessionStart and Setup command hooks spend running doesn't count toward the 60-second default, up to 10 minutes in total. Initialization can then last 11 minutes at most. If any value is set, `60000` included, that value is the limit even while a hook is still running.

Dev's fix is to remove the parameter:

```typescript
const warm = await startup({ options: { maxTurns: 3 } });
```